**Briefing for account managers: describing EFS to customers of our Amazon Bedrock product**

Our product serves Claude through Amazon Bedrock, and we offer Enterprise Frontier Safeguards (EFS) as a platform, for the models that EFS covers. The companies we sell to are our "end customers". These points are accurate to repeat in a call.

**On separation.** Each end customer who uses EFS has a Bedrock project of their own, linked to a user profile of their own. The profile identifies that customer to Anthropic. If an issue arises with one customer, Anthropic can isolate it from the others.

**On storage and review.** For every eligible end customer, we decide who holds the S3 bucket and KMS key. Review of Safety Cases goes to the same party.

| Situation | Data is stored in | Safety Cases are reviewed by |
| --- | --- | --- |
| Eligible, we hold bucket and key | Our bucket | Us |
| Eligible, they hold bucket and key | Their bucket | The end customer |
| Not eligible | Amazon's storage | Amazon |

**On turning it on for everyone.** Don't promise it. We attest to each customer's eligibility separately, and EFS goes only on eligible customers' projects. Enabling it for our whole AWS account or AWS Organization defeats the isolation, and requests that don't name a linked project can then fail with a 400 error.

**On health data.** EFS is not to be used for traffic containing protected health information (PHI), even where a Business Associate Agreement (BAA) with the cloud provider exists. EFS is also not currently available on Amazon Bedrock to an organization whose company has a BAA with Anthropic.